**The 365-day limit on a gifted Claude plan**

Three hundred sixty-five days from the date of purchase is how long a previously bought gift of a Claude plan lasts before it expires. A recipient holding an unredeemed gift email or link should work out the deadline from when the giver paid for it. This 365-day expiry applies to previously purchased Claude gift subscriptions; new ones cannot currently be bought.